Designs made in tools like v0, Bolt and Lovable can be put through an AI usability test from Claude, and so can Figma prototypes and live URLs. A running product and a prototype are therefore both valid things to test. The plugin in the Claude marketplace that launches these tests is called TheySaid.